**A stop timeout that runs out during the drain wait**

The stop timeout is how long a supervisor waits after `SIGTERM` before killing a Claude Code self-hosted runner. If it runs out while the runner is still in its `--drain-wait-sec` wait for running turns, the host kills the runner with work still running. Its sessions get no `post-session` hook. The runner also doesn't deregister, so the control plane can take a few minutes, and sometimes longer, to requeue those sessions. Runners execute cloud sessions for self-hosted environments, in public beta on Team and Enterprise plans.